While testing a recipe-planning chatbot on Claude Sonnet 5.6, a developer sees the model remark on how fast it writes. She never supplied that information, and her test request had no system prompt at all. She starts hunting for a setting to switch it off.

There is no such setting. The Claude API adds a brief note to the system prompt that tells Claude Sonnet 5.6 roughly how quickly it writes. The note is delivered whether or not the request contains a system prompt, and no request parameter disables it. Claude Sonnet 5.6 might mention its speed or repeat the note, which explains what she saw.

For her accounting, two points matter. The text of the note isn't billed. It does, however, count toward the context window, and toward a task budget if the request has one.